What remains when an affected Claude API call has to keep running inside a Claude Managed Agents (beta) cloud sandbox with `limited` networking? Relocating the call is the primary fix for the limited-sandbox restrictions, so that should be ruled out first. After that, identify which Claude organization owns the credential that the call uses. The fallback to check is whether it is possible to trust that organization.